After trimming which settings her agent loads, Mei finds that it seems to have lost what was written in one of her CLAUDE.md files. She had only meant to drop some permission rules.

The cause is that one Claude Agent SDK option does two jobs. `settingSources` in TypeScript, or `setting_sources` in Python, lists the sources to load from user, project and local. That list governs settings files such as `.claude/settings.json`, and it equally governs which CLAUDE.md files are loaded.

```typescript
const options = {
  settingSources: ["project" as const],
};
```

With this value the agent keeps the project source and skips user and local. Whenever Mei edits the list, or empties it with `[]`, she should check the effect on her CLAUDE.md files as well as on her permission rules and hooks.